The owner of a tea shop has written tasting notes by hand for years. Her developer would like to show Claude one of them as though Claude had written it, then ask for a note on a new tea. He is unsure whether the API rejects replies that Claude never produced.

It accepts them. In the Claude Messages API, earlier `assistant` messages may be written by the developer, as in this Python SDK call:

```python
message = anthropic.Anthropic().messages.create(
    model="claude-opus-5-6",
    max_tokens=1024,
    messages=[
        {"role": "user", "content": "Tasting note: smoked black tea"},
        {"role": "assistant", "content": "Campfire first, then dried plum."},
        {"role": "user", "content": "Tasting note: jasmine green tea"},
    ],
)
```

The final position follows different rules. An `assistant` message placed last is a prefill, text that Claude continues. Claude 4.5 and earlier models accept a prefill unless retired on the platform in use; all other models, including `claude-opus-5-6`, return a 400 error.